"Add these tasks first? add / go ahead without" is what a person is asked when the eval leaves some agent chains or expected breaks uncovered after the unchanged system has been scored. If nothing is uncovered, they see "Make that change, on this eval? yes / the eval is missing something" instead, where the change is the first one recommended. Only one of the two is asked, and it forms the Need part of the check-in closing Step 1: Baseline in anthropics/single-agent-loop-kit.